# Decision Guide: Stop or Resume After a Dropped Managed Agents Stream (C#)

Once a C# client has lost its event stream for a Claude Managed Agents session (beta), it has to choose between ending its loop and continuing. Three inputs feed the choice, gathered in this order with `events` set to `client.Beta.Sessions.Events`: a fresh stream from `events.WithRawResponse.StreamStreaming(session.ID)`, the status from `(await client.Beta.Sessions.Retrieve(session.ID)).Status`, and the history from `(await events.List(session.ID)).Paginate()`.

| What the status and history show | Decision |
|---|---|
| The session is `terminated`. | Stop. |
| The newest status event is an idle whose stop reason is not `requires_action`, and no `user.message` or `user.define_outcome` follows it. | Stop. |
| The newest status event is an idle with `requires_action`. | Resume. |
| A `user.message` or `user.define_outcome` comes after the newest idle event. | Resume. |
| Any other state applies. | Resume. |

**Why stop?** In the first two rows, nothing will arrive on the new stream that could end the reading loop, so the client would wait for an event that never comes.

**How to resume.** Go through the entire history, not only its latest entries, and answer each tool call that is still waiting. While doing this, pass over any event that lacks `ProcessedAt`, and leave such events out of the set of handled IDs. After that, read the new stream and skip each event whose ID is already in that set.

**When a waiting call must not be run.** The history cannot separate a custom tool call that never started from one that ran and whose result failed to send, since both appear to be waiting. A call must never be started twice, so check the client's own durable record of started calls before running anything.